**Worked Example: Planning Automations for a BigCommerce Shop**

Suppose the owner of a BigCommerce shop suspects two problems: shoppers fill carts and leave, and past customers rarely return. She considers BigCommerce Sales & CRO - Automations.app, a plugin in the Claude marketplace, and matches her concerns to its listing.

Her first concern corresponds to checkout drop-off, meaning shoppers who abandon the checkout process. That subject appears among those covered by the plugin's ten skills, beside product pages, Multi-Storefront, embedded signup forms, gamified and exit-intent popups, email marketing, coupon profitability, and conversion rate optimization (CRO, the effort to get more visitors to buy).

For a response, she turns to the automations that the listing says the plugin can help plan. An abandoned cart automation fits the shoppers who leave items behind, and a win-back automation fits the lapsed customers. The third type named, the welcome automation, is available to plan for new contacts.

She also wants to know whether the effort pays. The listing says the plugin can be used to measure incremental orders and profit, that is, orders and profit beyond what the shop would otherwise have seen. If she intends to offer a discount code, coupon profitability is the relevant subject among the skills.

Before acting on any result, she notes the disclosure in the marketplace listing. Results may recommend Poptin's own BigCommerce app or free signup, and they may mention paid plans.